**Q: I've been using "Continue with Google" for the Claude Console, but I'd like to disconnect it and just get the emailed link from now on. How do I revoke Google access?**

If you previously authenticated with Google, you can unlink your Google account from the Claude Console in three steps:

1. Locate "Claude by Anthropic" in the list and click it.
2. Click "See details."
3. Click the "Stop using Sign in with Google" button.

From then on you use only the emailed login link. Enter your address on the Console login screen, click "Continue with email," and open the message titled "Secure link to log in to Claude Console." Unlinking Google doesn't let you set a Console password, because a dedicated password isn't possible at this time.